**Docusign plugin: recipient and reminder tools**

The Docusign plugin for Claude includes three tools named for recipients and reminders:

- `listRecipients`
- `updateEnvelopeRecipients`
- `sendReminder`

The first two refer to recipients and the third refers to a reminder. All three are among the 24 tools shown on the plugin's Claude marketplace page, at claude.com/marketplace/plugins/docusign.